**`thread_not_found` can mean "no late results here"**

`thread_not_found`, returned as a 404 on a continue request, doesn't always indicate expiry. Some Claude Messages API message threads (beta, the `thread` request field) reject late results of async tools altogether, and this error is the only thing that reveals it. The API doesn't state a reason with the error, so an application discovers such a thread by sending a late result and seeing the request fail.